`RequestForHelp()` on `IBOAttendee`, the Attendee role's interface in the Zoom Windows Meeting SDK, lets a participant in a breakout room ask the host for help. It returns a bool. The breakout rooms example in the Zoom plugin for Claude puts a condition in front of it: if `IsHostInThisBO()` is true, the host is already in the room and no request is sent.

```cpp
if (attendee->IsHostInThisBO()) {
    std::cout << "[BO] Host is already in this room" << std::endl;
    return;
}

bool success = attendee->RequestForHelp();
std::cout << "[BO] Help request: " << (success ? "sent" : "FAILED") << std::endl;
```